`UserProfileId` narrows the IAM roles of an Enterprise Frontier Safeguards (EFS) S3 storage stack to a single customer. The CloudFormation parameter is empty by default, and a value is "uprof_" plus 1 to 58 letters, digits and "_". It is required when the bucket serves one customer of a company that offers Claude to its own customers. Once set, the roles accept only the calls Anthropic makes for that customer. An empty value lets them accept calls for the whole organization in `OrganizationId`, which can include the company's other customers.